**Will a 1-hour cache TTL keep my sandbox state around longer?**

*My data-analysis app uses Claude's code execution tool. I set a 1-hour TTL on my `cache_control` markers, hoping the container's state would be covered by it as well.*

The TTL you set applies to the prompt cache, and the code execution tool's container state is independent of that cache. Reason about the two separately. Code execution does touch caching in another way, as a server tool. When a request already has at least one `cache_control` marker, the API automatically places a breakpoint on the server tool result before the next iteration of the agentic loop. That breakpoint always uses the default 5-minute TTL, and its writes appear under `cache_creation.ephemeral_5m_input_tokens` in `usage`.